**"Answer in French" was set at turn 12, then the history was summarized**

An instruction like this one, delivered mid-conversation as a system message, no longer applies after a summary block replaces the range that held it. The Claude API's on-demand compaction (beta, `compact-2026-09-04` header) summarizes such messages too. The repaired `messages` order is:

1. The `compaction` block.
2. The next new `user` turn.
3. The French-language instruction again, as a `role: "system"` message.

That third message stays in the history for all later requests. Loops that keep recent turns after the block have separate placement guidance.